**How to open a new matter in the corporate-legal plugin**

These steps describe what the `matter-workspace` skill in Anthropic's claude-for-legal repository instructs Claude to do when a practitioner with matter workspaces enabled creates a matter, meaning a separate folder of context for one client or engagement.

1. **Choose a slug.** The slug is the matter's short name, written in lowercase with hyphens, such as `zenith-renewal`. Run:

   ```
   /corporate-legal:matter-workspace new zenith-renewal
   ```

   Claude is told to check that the slug appears in neither `matters/<slug>/` nor `matters/_archived/<slug>/`. If it is already taken, Claude is to ask you for another one.

2. **Answer the intake interview.** It covers seven items: the client; the counterparty, of which there may be several; the matter type; the confidentiality level; key facts in 2–5 sentences on what the matter is about, who the stakeholders are and what is at stake; any matter-specific overrides to the practice playbook; and the slugs of related matters.

3. **Pick a type and a level.** For corporate-legal, the typical types are M&A buy-side, M&A sell-side, financing, board matter, entity reorg, integration project and other. Confidentiality is standard, heightened or clean-team. Choosing heightened prompts extra care in cross-matter settings.

4. **Confirm the changes.** The skill has Claude show you what changed and obtain your confirmation before it writes.

5. **Receive the files.** Claude is to write `matter.md` from a template, seed `history.md` with a single "Opened" entry and create an empty `notes.md`.

6. **Decide whether to switch.** Creating a matter does not make it the active one. The skill forbids an automatic switch and has Claude ask whether you want to switch to the new slug now.